**Questions about Compliance API limits that have no simple workaround**

These questions cover Claude Platform's Compliance API, in which remote sessions run in the cloud and local sessions run on users' machines.

*Can I list remote sessions updated between two dates?*

Not with server-side filters. `GET /v1/compliance/apps/sessions/remote` offers `updated_at.gte` and `updated_at.gt` as lower bounds and has no `updated_at.lt` or `updated_at.lte`. Even the lower bounds return a 400 unless the request also sets `order_by=updated_at`.

*Is matching on `claude_project_id` the same as filtering with `project_ids[]`?*

It is not equivalent. Each remote session names its project in `claude_project_id`, and matching on that field is the fallback when the filter cannot be used. The list without `project_ids[]` is missing some sessions, though, so the result can be short.

*Can I ask for one user's remote sessions within one project?*

A single request cannot do it, because `project_ids[]` and `user_ids[]` together return a 400 `invalid_request_error`. A project filter also has to come with one, and only one, `organization_ids[]` value.

*Can I delete a single generated file?*

For an ID of the form `claude_gen_file_...` in a chat message's `generated_files` array, the answer is no: such a file cannot be deleted separately.

*Will a smaller `limit` prevent `transcript_page_read_limit_exceeded`?*

Lowering it does not reliably help. That code appears in `error.details.error_code` when a page from `GET /v1/compliance/apps/sessions/local/{session_id}/messages` is too large to read. After a failure with `order=desc`, read the session oldest first from the beginning, and give the client a request timeout of no less than 5 minutes for that pass.